**Code review: pruning old reminders from a Claude tool loop**

The change under review is a Python agent loop on the Claude Messages API. After each round of tool calls it adds a turn-scoped reminder, a system message with `clear_at: "next_user_message"` that the model sees for one turn (beta header `mid-conversation-system-clear-at-2026-08-21`).

```python
messages = [m for m in messages if m["role"] != "system"]  # drop old reminders
messages.append({"role": "user", "content": tool_results})
messages.append({
    "role": "system",
    "clear_at": "next_user_message",
    "content": "Request independent reads in one turn.",
})
```

**The two appends are correct.** A recurring reminder in a tool loop is the main purpose of turn-scoped messages, and the right position is after the `user` message holding the `tool_result` blocks.

**Delete the first line.** The filter is meant to stop reminders from piling up, but the API already handles that. The model receives only the copies located after the final user message. Each older copy has been cleared, so it renders nothing and consumes no input tokens.

**The filter also does harm.** It rewrites earlier history. When past messages are left as they were, the prompt cache continues to match, and on models with preserved thinking the thinking blocks that come later remain valid. On those models, dropping a cleared message makes every later thinking block fail the prefix check, and the request can get a 400 error.

```python
messages.append({"role": "user", "content": tool_results})
messages.append({
    "role": "system",
    "clear_at": "next_user_message",
    "content": "Request independent reads in one turn.",
})
```

**Model note.** If this loop will run on Claude Sonnet 5.5, reduce the frequency. That model might ignore a reminder repeated after every tool result.